# Onboarding memo: our message log only grows

To new engineers on the tutoring product: the array that we send to the Claude Messages API is append-only, and `role: "system"` messages placed mid-conversation are where newcomers most often break that habit.

**Changing an instruction.** When a student moves from algebra to geometry, add a new system message. Do not touch the old one. Editing or removing a system message that was already sent invalidates the prompt cache from that point forward. On models with preserved thinking it invalidates every later thinking block too, and the request can get a 400 error.

**How appending saves work.** Our `cache_control` breakpoint marks the last block that does not change, for example the end of the top-level `system` field or of the tool definitions. A message added after it leaves the prefix hash intact. By the next turn a lasting system message is stable history, the breakpoint can advance past it by hand or through automatic caching, and it is read from cache.

**One-turn hints.** "Do not reveal the answer yet" goes in as a turn-scoped message from the start, using `clear_at: "next_user_message"` and the beta header `mid-conversation-system-clear-at-2026-08-21`. After the student's next message it is cleared and costs no input tokens, in usage or in a token count, so pruning it gains nothing. Resend it verbatim. Dropping it, changing when it clears or rebuilding it with a new timestamp or token count fails the prefix check for later thinking blocks on those same models, again risking a 400 error.

**The one exception.** Few-shot lessons that we write ourselves may be edited. In them, a turn-scoped hint followed by an assistant turn and a user message never renders, so omit `clear_at` or omit the hint. Conversations resent with Claude's returned thinking blocks stay untouched, `clear_at` included.